**One case improved, then slipped: where is its history?**

A developer tuning a Claude-powered app through repeated eval rounds (hill-climbing, started with `/claude-api hillclimb`) may suspect that a case got better early on and worse later. Opening every round's results is unnecessary, because one table already tracks this. It has a line for each case, a column for each round, and the case's mean primary-metric score at each intersection. In the default working directory, `.claude/hillclimb/<flow-name>/`, that table is `trajectory/scores.tsv`.